**The cart changed between the question and the click**

An office-supplies reordering agent asks the office manager to approve checkout. She steps away, returns ten minutes later and says yes. Meanwhile the store's page has refreshed with a different total.

The browser toolset, in beta in the Python and TypeScript SDKs, gathers approvals through `confirm`, the callable that approves or refuses each call. An approval is based on the last state report, which the driver supplies through the `_browser_state` method in Python or `browserState` in TypeScript. The driver is the developer's code that operates the browser.

A page can change after that report, and the SDK does not check the page again before the approved call runs. The manager's yes therefore reflects the page as last reported, while the checkout click lands on the page as it is now. The developer should not count on the SDK to notice the new total.